**Pairing each EFS notification with a second check**

Two kinds of trouble can hit a customer who gets Enterprise Frontier Safeguards (EFS) through a platform: lost approval, and a failed key or bucket. Each has a notification that is useful but should not be relied on alone.

**Lost approval.** Anthropic may withdraw a customer's EFS approval and afterward refuse that customer's requests in a workspace where EFS is on. Status change events prompt an earlier look, yet some changes produce no event. The companion check is a scheduled read of `programs.efs` (`Programs.Efs` in C# and Go) on each customer's user profile, which surfaces the change before failed requests would. Finding `programs.efs.status` equal to `rejected` means the platform moves that customer's traffic off EFS. A customer who gets zero data retention (ZDR) instead of EFS is handled under the rules for stopping ZDR.

**Failed key or bucket.** The notification here is an email, sent when a key is revoked or disabled or when a bucket fails its daily check. It usually goes to the platform's organization, so the customer holding the key or bucket may know nothing until the platform tells them; the repair then happens in the customer's cloud account. The companion checks are asking customers with their own bucket to confirm that new objects keep arriving and, on Claude Platform, subscribing to encryption key events and customer-owned storage events. Recovery is the standard one for a failed key or failed bucket.

| Trouble | Notification | Companion check | Who acts |
| --- | --- | --- | --- |
| Approval withdrawn | Status change event | Scheduled read of `programs.efs` | Platform moves traffic |
| Key or bucket failure | Email, usually to the platform | Object arrival check; key and storage events on Claude Platform | Platform informs, customer fixes |